An extra page, in the claude-api skill's build-eval workflow, is a view built when the user asks for something that the eval deliverable does not show. With the lite report from `build-report-lite.mjs`, that request could be for a chart, a diff on the page, or a dashboard. The extra page sits beside `report.html` and never takes its place. It is built on request and is not offered unprompted.